**Getting all rows from a large Analytics API result**

A report from the beta Claude for Government Analytics API can hold more rows than one response returns. Simply repeating the request brings back the first page each time. To advance, resend it with every parameter unchanged (an exception is made for `limit`) and pass the previous response's `next_page` value in the `page` parameter. Continue for as long as the response shows `has_more` as `true`. If the API answers with status 400 and the code `cursor_param_mismatch`, drop `page` and begin again at the first page.